`id`, `categories` and `explanation` are the fields of each item in the `"violations"` array, the output that Anthropic's batch content moderation prompt requests from Claude. The prompt describes an item like this:

```
{
  "id": <message id>,
  "categories": [list of violated categories],
  "explanation": <Explanation of why there's a violation>
}
```

`id` identifies which message in the batch was flagged. `categories` is a list, so it can name more than one violated category. `explanation` states why the message counts as a violation.